A tool that writes radio ad scripts with Claude Sonnet 5.6 cuts each reply at the marker `###`. Its author added a retry wrapper, assuming that Claude might mention the marker while planning the script and end the reply before any copy was written.

The wrapper guards against something that does not happen. On the Claude API, strings in `stop_sequences` are matched only outside thinking. A sequence that Claude writes while it thinks does not end the response.

```json
{
  "model": "claude-sonnet-5-6",
  "max_tokens": 4000,
  "thinking": {"type": "adaptive"},
  "stop_sequences": ["###"]
}
```

With this partial request, a `###` inside Claude's reasoning passes without effect, and one written outside thinking is matched. For the same reason, a stop sequence cannot cap reasoning. The hard limit on thinking and text together is `max_tokens`.